"What do we swap this for?" asks the newest engineer at a company that makes a trivia-night app. The question writer calls the Claude API with a secret created years ago and tied to no account, and copies of the code run in several places.

The secret is a legacy workspace key, and it has no single successor. On Claude Platform, the choice depends on where each copy of the code runs:

- A workload that has an identity provider moves to Workload Identity Federation, which works without a long-lived key.
- Code that a developer runs on their own computer moves to CLI sign-in.
- Anything else gets a personal key, which acts as one person, or a service account key, which acts as a service account.

The engineer lists each copy of the question writer, notes where it runs, and picks the matching method for each one.